**Choosing a key for `select:cancel` in Claude Code**

*I use vim mode in Claude Code and bound plain `q` to `select:cancel`, but from the `Other` row of Claude's question it never cancels.*

A bare letter or digit is sent to the `Other` row and never reaches your bindings. Choose a key pressed with Ctrl or Alt. This entry in `~/.claude/keybindings.json` uses Ctrl+Q:

```json
{
  "bindings": [
    {
      "context": "Select",
      "bindings": {
        "ctrl+q": "select:cancel"
      }
    }
  ]
}
```

Once the file is saved, Ctrl+Q in the `Other` row closes a question where you select one option, in INSERT or NORMAL mode. It won't cancel in screen reader mode or in questions allowing several selections; use Escape there.